**Q: I mostly use Claude inside Excel and Outlook. Do my skills work there, and is there a special command I have to learn?**

They work there, and no command is required. Skills you've enabled in your Claude settings are also available in the Microsoft 365 add-ins: Claude for Excel, PowerPoint, Word, and Outlook. Describe your task naturally, and Claude recognizes when a skill applies and uses it automatically while you work.

If you'd like to choose one yourself, type `/` in the add-in's sidebar. That shows the available skills, and you can select one, for example `/debug` or `/deck-check`.